Pat Miller runs Small Business Owners Community, a nationwide solopreneur group and a daily podcast. He says the podcast could not exist without Claude Cowork handling production, and he now teaches Claude to other solo founders. Lina Ochman, Anthropic's Head of U.S. SMB, named him in her September 10, 2026 article about the Claude SMB Tour as an example of small business owners teaching other small businesses.